A marketplace owner may wonder whether changing one setting would alter which description of a Claude Code plugin takes priority when the marketplace entry and the plugin's `.claude-plugin/plugin.json` disagree. For four kinds of metadata, it would not: `defaultEnabled`, display fields like `displayName`, `version` and `name` are resolved by fixed rules. The setting that has no influence on them is the entry's `strict` field, which governs whether an entry can add components, such as commands, agents or skills, to a plugin that already ships a manifest.